Developers at Ravi's company report that Claude answers normally in Code sessions but can't connect to the internal MCP server or the self-hosted plugin marketplace. The company proxy carries only public traffic.

In Claude Desktop on 3P, the agent (the Claude Code engine behind each session) uses one proxy, the one resolved for the inference endpoint, so internal hosts are sent there too. A private package registry can hit the same problem.

The preferred fix is to let that proxy carry both kinds of traffic, which needs no other configuration. Otherwise, Ravi lists the direct domains in `NO_PROXY` through Claude Code managed settings (Claude Desktop 1.44121.1 or later), using leading-dot suffixes, and accepts that everything unlisted goes to the proxy:

```json
{
  "env": {
    "NO_PROXY": "localhost,127.0.0.1,::1,.example.corp"
  },
  "parentSettingsBehavior": "merge"
}
```

A device's first managed settings need `parentSettingsBehavior`; in existing settings, he leaves that key unchanged.